A project-management agent is connected to two outside tool servers over MCP, one for tickets and one for the team calendar, and both happen to offer a tool called `delete`. The approval prompt in the Rust app shows just "delete", so the reviewer cannot tell which system is affected.

In the Rust SDK's beta Claude Managed Agents stream, an MCP tool call arrives as `AgentMcpToolUse`. Alongside `id`, `name` and `input`, it carries `mcp_server_name`. Joining the server and tool names gives the approval check a label that identifies both:

```rust
// Event = BetaManagedAgentsStreamSessionEvents
// Permission = BetaManagedAgentsAgentEvaluatedPermission
Event::AgentMcpToolUse(call) if call.evaluated_permission == Some(Permission::Ask) => {
    let name = format!("{}/{}", call.mcp_server_name, call.name);
    confirm(&call.id, approve(&name, &call.input)).await?;
}
```

`approve` is your own function, taking the name and a `serde_json::Value` input. `confirm` is a helper that sends `BetaManagedAgentsEventParams::user_tool_confirmation` with the call's ID and `Allow` or `Deny`.